If a computer is asleep when a scheduled task is due, the task is missed at that time and runs when the computer wakes. Long processes likewise need the device to be awake. This is how Claude Desktop on third-party (3P) behaves. In that deployment mode, which uses an inference provider the organization configures, every session is local apart from Code sessions over SSH.